The `compaction` field asks the Claude API to summarize a conversation on demand, under the beta `compact-2026-09-04`. It must not appear in the same request as `context_management`. A compaction request carries the messages to be summarized together with this field:

```json
"compaction": {"type": "summarize"}
```

An application that normally sets `context_management` leaves that field out of any request that includes `compaction`.